Each Claude API request with the code execution tool runs in a new sandbox unless you tell it which earlier one to use. To continue in the same sandbox, you need its ID. After Claude runs code, the response reports that `id`, plus an `expires_at` timestamp, in a top-level object. That object is called `container`, and you send the ID back through the top-level `container` request parameter.